A nonprofit's grant-finding agent mostly works from saved records and opens websites only when a funder's page needs checking. The developer tagged the web browsing entry for on-demand loading the way she tagged her own tools, and the Claude API rejected the request.

Her custom tools accept `defer_loading: true` at the top level of the definition, which keeps them out of context until Claude finds them with the tool search tool (available on Claude 4.5 and later models). The browser use toolset, `browser_toolset_20260801`, follows a different rule, as does the computer use toolset, `computer_toolset_20260801`. A request that sets `defer_loading` on either entry itself is rejected.

The setting goes inside the entry's `configs` object, for each member tool. She removes it from the entry level and sets it there, making sure that it resolves to the same value on every enabled member.